Recovery checks are how Anthropic learns that an AI security server works again after the Inference hooks circuit breaker (Claude Enterprise only) has tripped and stopped enforcement. The checks start 3 minutes after the trip and repeat no more than about once per minute. A check passes on any valid verdict, whether allow or deny, which resets the breaker and brings enforcement back. A check that ends in a webhook failure, such as a timeout, changes nothing: the breaker stays tripped and checking continues.